**Help, every memory I list from my store on Bedrock comes back with `"content": null`. Did my memories get wiped?**

A `null` there is the normal result of the default view and does not mean the memories are empty. In the Claude API beta on Amazon Bedrock, List Memories has an optional `view` query parameter that decides whether each memory includes its `content`. It defaults to `basic`, which sets `content` to `null`. Ask for `full` to have the content included:

```
GET /anthropic/v1/memory_stores/{memory_store_id}/memories?view=full
```

The trade-off is page size. With `view=full`, a page holds at most 20 items, even though `limit` otherwise goes up to 100.